Deepak keeps several repositories under one parent folder that isn't itself under git, and he starts Claude Code tasks from there. Finished tasks linger in his list because each removal is turned down.

Claude Code v2.1.214 fixed two removals that had been refused on every attempt. The first matches Deepak's layout: a background session dispatched from a non-git directory, such as a multi-repo workspace folder, that then entered a worktree. It became deletable from agent view, the research-preview screen opened with `claude agents`, provided the worktree itself belongs to a git repository. The cleanup is resolved from the worktree rather than from the dispatch directory. The second concerned a completed session after the background service had gone idle, which became removable with `claude rm` or from agent view.